# How to run an infringement triage with the ip-legal plugin

These steps describe the infringement-triage skill in the ip-legal plugin of Anthropic's claude-for-legal repository, and what the skill instructs Claude to do at each stage.

**1. Configure the practice profile.** The skill has Claude start by reading `~/.claude/plugins/config/claude-for-legal/ip-legal/CLAUDE.md`. If that file still contains `[PLACEHOLDER]`, Claude is to stop and send you to `/ip-legal:cold-start-interview`, the interview that writes the profile.

**2. Invoke the skill.** Type the command, then describe the facts and the right at issue:

```
/ip-legal:infringement-triage "former engineer took notes on our model architecture to a competitor — possible trade secret?"
```

The bare command also works. The skill then asks which right is involved and asks for the facts:

```
/ip-legal:infringement-triage
```

**3. Name the right.** The choices are trademark, copyright, patent, trade secret or mixed. For a mixed matter, Claude is told to run each right separately and not to blend them.

**4. Answer the common intake.** Whatever the right, the intake covers party posture (whether you are the senior party or the accused), jurisdiction, timing and exhibits. Claude then walks the factors for the chosen right and writes the triage memo.

**5. Read the closing items.** The output ends with recommended next steps. If your role is non-lawyer, it also includes the non-lawyer gate. If your practice posture supports asserting the right, and only then, Claude offers to draft a cease-and-desist through `/ip-legal:cease-desist` or a takedown through `/ip-legal:takedown`. The skill forbids drafting either document automatically.

The result is a triage for attorney review and is not a finding of infringement or non-infringement.